**Q: I've built comp sheets for years. Looking at the Daloopa plugin for Claude, my read is that `comp-sheet` produces an Excel file and goes into operating metrics. Have I got that right?**

Yes, on both points. The Daloopa plugin's listing in the Claude marketplace describes `comp-sheet` as "Build an industry comp sheet Excel model with deep operational KPIs." A comp sheet sets comparable companies side by side, and KPIs are key performance indicators. The skill's output is therefore an Excel model at the industry level, with operational measures covered in depth.

The plugin also lists a similarly named skill, `comps`, which is separate. That one is described as trading comparables analysis with peer multiples and implied valuation.